Archiving a session before deleting it protects memory stores in self-hosted Claude Managed Agents. A session's sandbox may hold changes to memory stores that it hasn't saved yet, and deleting the session loses those changes. When you archive first, the sandbox gets time to save them.